Twelve store channels at a bakery chain need the same Claude Bundle attached, and the operations developer has been clicking through them individually. She searches the Terraform provider for a way to define the Bundle and finds none.

No Terraform resource creates a Bundle; that can be done in claude.ai. The attachment is what Terraform manages. The resource `anthropic_beta_claude_tag_bundle_target` represents a Bundle target, which attaches a Bundle to a Claude Tag channel or workspace. Destroying it detaches the Bundle.

Four data sources read what exists:

- `anthropic_beta_claude_tag_bundle` reads one Bundle.
- `anthropic_beta_claude_tag_bundles` reads the organization's Bundles.
- `anthropic_beta_claude_tag_bundle_target` reads one Bundle target.
- `anthropic_beta_claude_tag_bundle_targets` reads a Bundle's targets.

She creates the Bundle in claude.ai and declares targets for the channels, using the arguments in the Terraform Registry. The Claude Tag API is in beta and requires a Claude Enterprise organization.